Priya leads a data engineering team that has collected a dozen custom slash commands in Claude Code. She wants to learn which ones people actually type, so she can retire the rest, and so far she has been asking around in meetings.

The `UserPromptExpansion` hook event answers the question directly. A hook is a user-defined handler, such as a shell command or HTTP endpoint, that Claude Code runs automatically at a specific point in its lifecycle. `UserPromptExpansion` fires when a command typed by the user expands into a prompt, before that prompt reaches Claude.

Priya can attach a script that records each invoked command. The same event serves two other purposes she may need later: blocking specific commands from being invoked directly, and injecting context for a particular skill, such as extra notes whenever a pipeline skill is typed.